**Still getting "C" back after leaving Claude Opus 4.5**

Grading code needs only the letter of a multiple-choice answer from the Claude Messages API. On `claude-opus-5-6`, the request ends with the `user` question, and the `system` field asks for nothing but the letter. A `max_tokens` of `1` has to go up so that the entire response fits. The code then reads the `text` block and uses the letter alone, with no `The answer is (` attached. Those changes retire the prefill, the trailing `assistant` message that Claude Opus 4.5 accepted and Claude Opus 5.6 rejects with a 400 error.